**Captions with speakers, languages and optional translation**

Turning speech into captions as it is spoken, identifying the speaker, working in multiple languages and, optionally, translating are capabilities that the partner-built Zoom plugin's Windows example attributes to a single feature. That feature includes automatic speech recognition and is called live transcription in the Zoom Video SDK. The Zoom plugin that describes it is part of Anthropic's knowledge-work-plugins GitHub repository.